The head of a university technology transfer office is considering a patent research connector for her staff, who work in Claude. Before a team meeting she wants to read how the product works and find the vendor's statement on privacy, and she needs the right addresses.

The connector is from DeepIP, an AI patent intelligence platform, and its listing in the Claude marketplace gives both links. DeepIP's product documentation is at https://docs.deepip.ai/ and its privacy policy is at https://www.deepip.ai/privacy-policy.

These two pages are separate from the addresses used for setup. To connect, a user adds a regional URL as a custom connector in Claude, either `https://app.deepip.ai/mcp` for the United States or `https://app.eu.deepip.ai/mcp` for Europe, and then signs in with a DeepIP account. The connector gives Claude read-only search and retrieval over patent and IP-legal sources.